**Skills in Claude: just another name for artifacts?**

No, they are separate features. Skills are reusable sets of instructions that teach Claude specialized workflows. What a Skill contains is guidance for Claude on how to carry out a particular kind of work, and that guidance can be used again.

An artifact is an output that you create with Claude, such as a document, deck, design, dashboard or prototype, shown in a dedicated window beside the conversation. If what you want is a finished item to edit or share, ask Claude for an artifact. If you want Claude taught a specialized workflow through instructions that can be reused, Skills are the feature that fits.